An eyewear retailer's support lead refuses to delete the checking rule from the Claude agent's prompt, because a wrong refund amount means an angry customer. The developer wants it gone, since a newer model obeys "verify twice" literally and bills for the extra work.

A prompt audit can narrow such a rule and keep its purpose. In Anthropic's support-desk example, Claude Code's `/claude-api prompt-audit` command proposed this edit:

```text
-After any refund or escalation, verify twice before submitting: re-fetch
-the order, re-check every figure in your reply against the fresh lookup,
-and review the reply a second time for errors.
+Before submitting a refund or an escalation, re-fetch the order and confirm
+every figure in your reply matches the fresh lookup.
```

The fresh order lookup and the figure check both stay. The second review of the reply goes. Because edits arrive as a diff, the support lead can read the new wording before it ships.